Two needs on Claude Platform are met by the same command-line tool. The first is reaching any API resource from a terminal, which works because each resource has a subcommand. The second is storing resources as files under version control, for which one command is the recommended approach. The tool is the Anthropic CLI, run as `ant`, and the recommended command is:

```
ant apply
```